`async def handle(raw: bytes, headers: dict[str, str])` is the signature of the Python webhook handler that wakes a Claude Managed Agents self-hosted worker. It decodes the raw request body, verifies it together with the headers, and branches on the event type. Only `session.status_run_started` launches `drain()`, the coroutine that empties the work queue. `client` is an `anthropic.AsyncAnthropic` instance.

```python
async def handle(raw: bytes, headers: dict[str, str]) -> dict:
    event = client.beta.webhooks.unwrap(raw.decode(), headers=headers)
    if event.data.type != "session.status_run_started":
        return {"status": "ignored"}
    asyncio.create_task(drain())  # keep a reference if your framework may GC it
    return {"status": "accepted"}
```